Wildcard repository entries in a Claude Tag Bundle have two forms: `owner/*` on github.com and `host/owner/*` on a GitHub Enterprise host. Either one names every repository that the GitHub App reaches in the GitHub organization `owner`, and it also covers repositories that the App reaches there later. Only the write access list, `repositories`, takes a wildcard. The Claude Tag API is a beta for Claude Enterprise organizations only.